`rolling_conversation_cache` is the name in `merchant_agent_runtime`, the merchant agent's Messages API turn loop in Anthropic's `commerce-agents` repository, for the cache breakpoint that each model call carries on the newest persisted message. The breakpoint is placed on the outgoing request only. Two further names cover thinking: every call sends thinking in `thinking_mode` at `thinking_effort`, and that includes the calls of the analysis delegate, which runs behind the `run_analysis` tool.